**Q: I've written my custom tools in Python. Where do I plug them into a Claude Agent SDK agent?**

Two settings of `ClaudeAgentOptions` do the wiring. `mcp_servers` maps a server name that you choose to a bundle of tools, and `allowed_tools` lists the names of the tools. The guided demo in Anthropic's agent-sdk-workshop repository sets them like this:

```python
mcp_servers={"research": research_server},
allowed_tools=[
    "mcp__research__search_company_news",
    "mcp__research__get_company_financials",
    "mcp__research__get_recent_press_releases",
    "mcp__research__get_competitive_landscape",
],
```

Here `research_server` is the bundle, which `create_sdk_mcp_server()` builds from `@tool`-decorated functions, and `"research"` is the name it is registered under. That same name appears inside each entry of `allowed_tools`. In the demo, these two settings are what changes when tools are switched on.